**Q: My understanding is that writing the document is the last step in the earnings-analysis skill's workflow. Is that right?**

No, one more phase follows it. The earnings-analysis skill, in the earnings-reviewer plugin of Anthropic's financial-services repository, has a five-phase workflow, and writing is only the fourth. Phase 4, Report Creation, is budgeted at 2-3 hours and produces an 8-12 page DOCX report with a specific structure, whose page-by-page templates are in `references/report-structure.md`. Phase 5, Quality Check & Delivery, takes 30 minutes and verifies content, formatting, accuracy and timeliness before the report is delivered. The quality checklist and the common mistakes to avoid are in `references/best-practices.md`.